Two checks run before each shell command on Sofia's machine. Her own approves routine commands to save clicks, and one from a plugin her team installed sometimes objects. She wonders which wins when they disagree.

In Claude Code both are `PreToolUse` hooks, handlers that run before a tool call and return a `permissionDecision`. When multiple such hooks return different decisions, precedence is fixed:

`deny` > `defer` > `ask` > `allow`

If Sofia's hook returns `"allow"` and the plugin's returns `"deny"`, the call is prevented. If the plugin's returns `"ask"`, that outranks her approval and she is prompted to confirm. A `"defer"`, which ends the turn so the tool can be resumed later and requires non-interactive mode with the `-p` flag, beats `"ask"` and `"allow"` but loses to `"deny"`. Her convenience hook therefore cannot override a stricter answer from another hook.